**Showing your own tips in the Claude Code spinner**

To have Claude Code display tips written by you or your team in its spinner, list them as strings in an array under `tips`. If the built-in tips should disappear entirely, add the optional `excludeDefault: true`. Both keys belong to a setting introduced in version 2.1.45 (February 17, 2026) and named `spinnerTipsOverride`. This example supplies one tip and leaves the optional key out:

```json
{
  "spinnerTipsOverride": {
    "tips": ["Update the changelog with each release"]
  }
}
```